# Decision guide: which request retrieves Message Batch results on your platform

The Retrieve Message Batch results endpoint (beta API reference) returns the outcomes of the requests in a Message Batch. Its path ends in `/v1/messages/batches/$MESSAGE_BATCH_ID/results` on all three platforms below. The host, the credential and the place where a workspace is named differ.

**Use the Claude API form if you call Anthropic directly with an API key.** The key is sent as a bearer token.

```bash
curl https://api.anthropic.com/v1/messages/batches/$MESSAGE_BATCH_ID/results \
    -H 'anthropic-version: 2026-10-21' \
    -H "Authorization: Bearer $ANTHROPIC_API_KEY"
```

**Use the AWS form on Claude Platform on AWS.** The host includes the AWS region, the request is signed with AWS SigV4, and the workspace ID travels in a header.

```bash
curl https://aws-external-anthropic.$AWS_REGION.api.aws/v1/messages/batches/$MESSAGE_BATCH_ID/results \
    -H 'anthropic-version: 2026-10-21' \
    --aws-sigv4 "aws:amz:$AWS_REGION:aws-external-anthropic" \
    --user "$AWS_ACCESS_KEY_ID:$AWS_SECRET_ACCESS_KEY" \
    -H "x-amz-security-token: $AWS_SESSION_TOKEN" \
    -H "anthropic-workspace-id: $ANTHROPIC_AWS_WORKSPACE_ID"
```

**Use the Google form on Google Cloud (Anthropic managed).** The project and the workspace are both segments of the URL, and the bearer credential is an access token printed by gcloud.

```bash
curl https://claude.googleapis.com/v1/projects/$ANTHROPIC_GOOGLE_CLOUD_PROJECT/locations/global/workspaces/$ANTHROPIC_GOOGLE_CLOUD_WORKSPACE_ID/invoke/v1/messages/batches/$MESSAGE_BATCH_ID/results \
    -H 'anthropic-version: 2026-10-21' \
    -H "Authorization: Bearer $(gcloud auth application-default print-access-token)"
```

The endpoint defines three optional headers: the strings `anthropic-version` and `anthropic-workspace-id`, and `anthropic-beta`, an array of AnthropicBeta values. All three commands set `anthropic-version` to `2026-10-21`. Only the AWS command sends `anthropic-workspace-id`, and none of them sends `anthropic-beta`.